A greenhouse-monitoring product lets an agent request changes to vents and sprinklers. A grower stopped the agent while several of those requests were unfinished, and the developer needs to know whether to keep treating them as live.

The answer depends on whether the Claude Managed Agents (beta) session has async tools. In such a session, the agent calls its tools from scripts that it writes. A `user.interrupt` event then does more than stop the turn: it also ends the unfinished scripts on the threads that it reaches and closes their calls. In Python:

```python
client.beta.sessions.events.send(
    session.id,
    events=[{"type": "user.interrupt"}],
)
```

The send returns once the event is queued, and the interrupt applies afterward. A call can close while someone is still approving it, and a simple approve-then-run loop would run the tool anyway. The client should avoid opening a vent for a call that the interrupt already closed.